**The no-gap procedure for a single Docker Compose tunnel host**

The no-gap procedure is the alternative to a normal redeploy of a Claude Enterprise MCP tunnel on one Docker Compose host. A normal redeploy leaves a gap: the host accepts no new requests until its open calls end and the new tunnel client connects. The no-gap procedure keeps the host serving by starting a second Compose project from the same directory before the first one is stopped. It has conditions that must all hold, and otherwise the change is deployed with the gap.